`make_options`, the options builder in the `merchant_agent_sdk` package of anthropics/commerce-agents, accepts more than `backend`. Its other parameters are `config`, `session_id`, `merchant_id`, `operator`, `max_turns` and `skills_dir`. The `skills_dir` argument names a project's own skills directory to use in place of `../skills`. The `operator` value is what the backend stamps on the changes staged during the conversation with the merchant agent.